An agent sorts scanned seed packets into a catalog for a community seed library, and its closing message is usually a bare "Done." The developer can't tell which folders it opened or which packets it skipped without reading every step.

With Claude Managed Agents (beta), one debugging technique is to make the agent report on itself through its system prompt. Add logging instructions that tell it to summarize what it did and what it found, for example:

```text
When you finish, summarize the actions you took
and what you found, including any packets you skipped.
```

The summary can then be read in the transcript of the Claude Console's session viewer, which Developers and Admins can open. It complements two other checks: `session.error` events for errors, and the Inspector's **Tools** tab for each tool's failures.